Suppose a team wants to see how its Claude Managed Agents (beta) agent handles one task on a different model, and has no wish to publish a new agent version for the experiment. The same situation arises when a single session needs one more tool than the agent defines. Both cases are handled at session creation by changing only the relevant parts of the configuration for that session. The mechanism is the overrides object, passed as the `agent` parameter with its `type` set to `agent_with_overrides`.